A build engineer, Tomasz, downloaded Claude Code for a Linux server and searched for a signature embedded in the file, as he would on a Mac. He found nothing to verify, because Claude Code's Linux binaries are not individually code-signed.

The right check depends on how Claude Code arrived on the machine. For a direct download from the `claude-code-releases` bucket, or an install made with the native installer, he verifies the release's `manifest.json`. That file lists SHA256 checksums for every platform binary and is signed with an Anthropic GPG key, for releases from `2.1.89` onward. After importing Anthropic's public key and downloading the manifest with its signature, he runs:

```bash
gpg --with-fingerprint --verify manifest.json.sig manifest.json
sha256sum claude
```

He confirms the key fingerprint and compares the checksum with the manifest's value. With apt, dnf, or apk, the package manager verifies signatures automatically using the repository signing key.